Marisa runs support agents for a furniture retailer on Amazon Bedrock. One container of agent memories was built for a product line that has been discontinued, and she wants to retire it. Her teammate asks whether they could bring it back if the line returns next spring.

The operation she needs belongs to Claude Managed Agents on Amazon Bedrock: archiving a memory store, which is a named container for agent memories. It is a beta endpoint:

```
POST /anthropic/v1/memory_stores/{memory_store_id}/archive
```

The answer to her teammate is no. Archiving a memory store on Bedrock can't be undone. Marisa therefore checks with the merchandising team that the line is really finished before she sends the POST with the store's ID in the path.